Twenty credits is the least that captioning a video through QuickDesign can cost, a per-call floor that covers infrastructure overhead, so clips of 8 s or 15 s are billed at 20. Above the floor the rate is 1 credit for each second of source video (60 per minute), making a 90 s video 90 credits. On fal.ai, which runs the endpoint, the cost is $0.03 per source minute, according to the quickdesign skill. These prices apply to the `quickdesign video subtitle` command.